**Q: Some timesheet hours have no job attached. What happens to them in job costing?**

They go to unallocated labor, and they go there visibly. The payroll-prep skill in Anthropic's small-business plugin tells Claude to keep hours with no job assigned in that bucket where the owner can see how much labor is drifting into it. The skill's Books Sync reference adds that a large unallocated bucket is itself worth reporting. These hours also figure in the reconciliation check after posting, where job-allocated hours must sum to total paid hours minus whatever went unallocated, and the report back to the owner states the unallocated amount alongside the amount allocated to jobs.